**`ant auth login --profile admin --admin` fails with `This organization doesn't allow signing in without an API key`. Workaround?**

Rerun the `ant` CLI's admin sign-in commands with `--scope "org:admin"` where `--admin` was. You still need the admin role for that scope. In your administration shell:

```bash
ant profile list
unset ANTHROPIC_API_KEY
ant auth login --profile admin --scope "org:admin"
export ANTHROPIC_AUTH_TOKEN=$(ant auth print-credentials \
  --profile admin --access-token)
```

The token you get this way has a limit: it can manage your Claude Console organization, for example with `ant organization:users list`, but it can't call Claude.